**The close packet in month-end-prep**

Month-end-prep is a skill in Anthropic's Small Business plugin that reconciles a business's accounting ledger against payment processor settlements. In Step 8 of its workflow it exports a close packet, which consists of two files: a workbook named `close-packet-[YYYY-MM].xlsx` and a summary named `close-packet-[YYYY-MM]-summary.pdf`. The skill tells Claude to save both to the Desktop, or to a path the user specifies, and then to confirm where the files are.

The workbook always has three sheets. `P&L` holds the ledger's profit and loss data, formatted. `Reconciliation` sets matched and flagged transactions side by side. `Action Items` lists whatever flags remain outstanding, such as uncategorized items and missing receipts.

A fourth sheet, `Payroll`, is conditional. It appears only when a payroll connector, either Gusto or QuickBooks Payroll, is connected. It places the month's payroll totals from the Step 5a cross-check beside the ledger's payroll expense and shows the delta between them. With no payroll connector, Step 5a is skipped, the workbook has no `Payroll` sheet, and the summary says "no payroll connector". The ledger's payroll expense lines are still present in the P&L, but they are unchecked.

The PDF is limited to one page. The month and the business name sit at the top. It also carries three key figures (revenue, gross margin % and net income), the plain-English P&L narrative written in Step 7, and the count of open action items when there are any.

Missing receipts are one kind of action item, and the receipts check has its own fallback. If the Desktop connector is unavailable, the skill has Claude ask the user to confirm receipt status for each flagged expense.